**Our shared HTTP wrapper labels every request as JSON, but my OAuth helper produces `key=value&key=value` strings. Which format does Claude Platform OAuth actually want?**

Either format works, but the label has to agree with the body. The pushed authorization request (PAR), token and revocation endpoints of Claude Platform OAuth (beta) take a JSON body or a form-encoded one, and you set the `Content-Type` header to match what you send.

Your current combination pairs a form-encoded body with a JSON label, so fix one side. To keep the helper's output, override the wrapper's header:

```text
Content-Type: application/x-www-form-urlencoded
```

To keep the wrapper's header as it is, serialize the same parameters as a JSON object instead.